Priya tracks spending for a startup whose app answers questions about a long insurance policy PDF. Last month the engineers stopped attaching the PDF to every Claude API call. They uploaded it once to the Files API, the part of the Claude API that stores files, and began sending its short file ID instead. She expected the input token count to fall, and it did not move.

Nothing is broken. A file ID makes each request smaller but not cheaper. The app sends a short ID in place of the PDF, but the API still gives Claude the whole policy for each question. The policy therefore counts as input tokens in every request, just as it would without a file ID. What her team gained is a small request, which reaches the API faster and stays under the API's request size limit.